Daniel, a freelance web developer, had taken to requesting a fresh review after every edit Claude Code made, including a typo fix in a button label. He also wondered why one review seemed to return nothing right away.

The command he was using, `/code-review`, has Claude review a change in a clean context without the session's history. It runs in the background and takes anywhere from seconds to a few minutes. The findings appear in his conversation once it finishes, so a short wait is normal.

Each run counts against his usage like any other Claude Code task. Daniel should save `/code-review` for changes that deserve a second look, such as his rewrite of the client's order form. A one-line label fix often needs only a glance at the changed line with `/diff`.